**When Claude can no longer see an earlier screenshot**

In a long Claude Code session with many images, Claude may lose sight of a screenshot shared earlier. This happens once the upcoming request would exceed the number of images and PDFs the API allows, or the total size that Claude Code permits. At that point Claude Code leaves a batch of the older images and PDFs out of the request. The remedy is to share the needed image a second time.